**The role that encrypts and decrypts with a Claude CMEK key**

Encrypt and decrypt permission on a workspace-limited AWS KMS key, used as a Claude Platform customer-managed encryption key (CMEK), goes to the IAM role `arn:aws:iam::915198916910:role/anthropic-cmek-client-us`. The grant is written as `"Action": ["kms:Encrypt", "kms:Decrypt"]` together with `"Resource": "*"`, subject to conditions on the organization ID and the workspaces' compartment IDs. To find it in the key policy, look for the statement with the `Sid` `AllowAnthropicCMEKCrypto`.